A behavioral score or a predicted preference is inferred about a person, and for the purposes of privacy triage such an attribute is to be handled as personal data. What the score represents should not be hidden by the description "we're just computing a score". Claude receives this instruction on inferred data and derived attributes from `use-case-triage`, the privacy-legal plugin skill in Anthropic's claude-for-legal GitHub repository that checks whether a processing activity needs a Privacy Impact Assessment.